**Can I run one Cowork task with memory out of the picture?**

Yes. In Claude Cowork, open the "+" menu and turn off "Memory" before you start the task. That one switch covers both directions: the task doesn't use what is already in your memory, and it doesn't add anything to it.

The order matters, so turn "Memory" off first and then describe the task. For example, if you want Claude to draft a one-off party invitation without drawing on or adding to your memory, switch "Memory" off in the "+" menu and then send the request.